A security reviewer at a logistics company reads that employees' own Claude Code plugins cannot overturn the company's denied commands. He wonders whether that also stops such a plugin from calling a tool by itself.

It does not. The protection named "Deny rules hold" in the built-in `sec-default` mod concerns a person's hooks answering the events `tool.check` or `tool.judge`. A mod, which is a plugin whose behaviour lives in a hooks module, can also make calls of its own through `$.tool.call` or `$.mcp.call`, and those fall outside that protection. The control over them is a different option, `allowManagedModsOnly`, set in managed settings:

```json
{
  "pluginConfigs": {
    "cc-plugin-sec-default@builtin": {
      "options": { "allowManagedModsOnly": true }
    }
  }
}
```

With it on, only mods the organization deploys through managed settings and those built into Claude Code load. A person's module already running when the option is set keeps running until it next loads or reloads.